Committing new code while contesting a refusal in Anthropic's directory has a consequence: the new commit replaces the refused plugin version, and the appeal no longer applies. A refusal blocks one version, and the appeal covers that version. If the version is still in place and Anthropic accepts the developer's argument, it gets published. That is the result of a successful **Appeal this decision** request for a refused version in the developer portal at claude.ai/directory/manage.